A landscape architect's planting-plan describer started as a one-person project, funded by the Claude API credits from her Claude Ultra plan. When partners join, she upgrades to Claude Team and assumes the monthly credits will keep flowing into the same Claude Console organization without any action.

They need to be claimed again. An upgrade from Max or Ultra to Team ends the link to the Max or Ultra plan, and a Team owner can claim the team's credits only after the Team plan has been active for 7 days.

Once that week has passed, someone who is Primary Owner or Owner on the Team plan, and who has the Admin or Billing role in the Console organization, opens **Organization settings > Billing** on claude.ai. In the **API credits** section, they select the organization and link it. Purchased credits can cover any gap before then.